Before a SaaS app can act on someone's Zoom account, it has to send that user to Zoom's authorization page at `https://zoom.us/oauth/authorize`. The redirect carries `response_type=code`, `client_id`, `redirect_uri` and `state`, and the state value is generated and stored in the session first:

```javascript
const state = generateSecureState();
req.session.oauthState = state;

res.redirect(
  `https://zoom.us/oauth/authorize?` +
  `response_type=code&` +
  `client_id=${CLIENT_ID}&` +
  `redirect_uri=${REDIRECT_URI}&` +
  `state=${state}`
);
```

In "Building a SaaS App with Zoom OAuth Integration", a guide in the partner-built Zoom plugin from Anthropic's knowledge-work-plugins repository, this logic is the handler for the GET route `/connect-zoom`.